A mobile developer wants a review of his local branch. His working copy also holds half-finished edits to files that are already in the repository. He assumes that only what he has committed will be sent, so he doesn't bother tidying up first.

That assumption is unsafe with `/ultrareview` in Claude Code. Version 2.1.283 (September 25, 2026) changed the `/ultrareview` launch dialog to say that reviewing a local branch may upload uncommitted changes to tracked files. Tracked files are the ones git already follows, so his unfinished edits fall under that notice.

He reads the dialog before confirming the launch. Because he wants feedback on the finished work only, he sets the half-done edits aside first and then runs `/ultrareview` on the branch.